An associate on a private equity deal team wants to try turning a stack of filings into a searchable wiki, and her manager asks how long the trial takes and what it costs. The knowledge-wiki quickstart (`managed-agents/knowledge-wiki` in the GitHub repository anthropics/claude-quickstarts) gives her a reference point. It reads a document set once into a markdown wiki held in a Claude Managed Agents memory store, then answers questions from that wiki. Its recorded run used the default `core` tier, which is 8 SEC filings totalling 2.8 MB of text. That run finished in 23 minutes and cost about $16 at list price. She fetches the same documents with:

```bash
python3 fetch_data_room.py --tier=core
```

She should present the $16 and 23 minutes as one recorded result, because her own run will vary with the model, the corpus and current pricing.